Ten tools make up the set that a Claude Marketplace integration offers for customer support work from Claude. Grouped by the verb in their names, five start with "get": `get_account`, `get_contact`, `get_issue`, `get_issue_messages`, and `get_user`. Two start with "search": `search_accounts` and `search_issues`. Another two start with "update": `update_account` and `update_issue`. The remaining one is `create_issue`. The integration that provides all ten is Pylon, which connects Claude to Pylon's customer support platform.